# Design Note: Placement, Scope, and Failure Behavior of Inference Hooks

This note describes four design properties of inference hooks, the Claude Enterprise feature in which Claude consults a customer-hosted server for an allow or deny decision before generating a response.

## Placement

The check is performed within Claude's infrastructure. It is not carried out on a user's device, so nothing installed on employees' machines is needed for it to work.

## Scope

An organization sets up inference hooks once, and that setup applies organization-wide. It spans Claude, Claude Code, Cowork, and more. Tool calls are within scope regardless of whether they come through skills, plugins, or connected tools.

## Tool calls before execution

Prompts go to the server whenever inference hooks are on. Sending tool calls ahead of execution is tied to a separate setting named "Validate tool calls." While it is on, Claude passes tool calls to the same server before they run. A server for an organization that enables this setting should be built to handle two kinds of pre-check: prompts awaiting generation and tool calls awaiting execution.

## Failure behavior

Claude waits on the server's answer, so the design has to define what happens when no answer comes. The "Failure handling" setting covers an unreachable server, an error response, and an answer that does not arrive in time. Out of the box, the affected request continues without being checked. Blocking is the alternative an organization can select in that setting.

## Consequence

One server decides for the whole organization, so under the default, its availability determines whether requests are checked.